**My script crashes with "Reached maximum number of turns"**

*Experienced with the TypeScript Agent SDK, but this surprised me: I set `maxTurns: 15`, got a result message, and then the process still threw. Why both?*

Both happen by design. If a Claude Agent SDK session hits its turn limit before the agent finishes, the result message carries the subtype `error_max_turns`, and checking `subtype` detects that ending. With a single-shot `query()` call, an error containing `Reached maximum number of turns` is raised right after that result is yielded. Put the loop in a try block so the program exits cleanly:

```typescript
import { query } from "@anthropic-ai/claude-agent-sdk";

try {
  for await (const message of query({
    prompt: "Create a static website with a home page and an about page",
    options: { maxTurns: 15 },
  })) {
    console.log(message.type);
  }
} catch (error) {
  console.log(`Session ended with an error: ${error}`);
}
```